**Q: How do I hook up the Claude Code CLI to VS Code? Sometimes I use the built-in terminal, sometimes a separate terminal app.**

The steps depend on the terminal, and both routes connect the standalone Claude Code CLI to the Claude Code VS Code extension.

**In VS Code's integrated terminal:** with the extension installed, open the terminal with `` Ctrl+` `` and run `claude`. The CLI connects automatically, with no further command.

**In an external terminal:**

1. Run `claude` in the folder that's open in VS Code.
2. Type `/ide`.
3. Select VS Code.

After connecting, diffs open in the editor and Claude can read VS Code's errors and warnings. Install the standalone CLI first, because the extension doesn't add `claude` to your terminal.